**Q: Since skill-creator suggests test cases, I assume it also runs my test suite and gives me scores. Is that right?**

Not according to Anthropic's Complete Guide to Building Skills for Claude. The guide notes that the skill-creator skill helps you design and refine skills, but that it does not execute automated test suites or produce quantitative evaluation results. Suggesting test cases from a skill's stated purpose is part of its review role; running them automatically is not. For automation, the same guide describes scripted testing in Claude Code, which gives repeatable validation across changes, and programmatic testing via the skills API, where evaluation suites run systematically against defined test sets.